Every run with a consultant model configured scored below every run without one in a set of Anthropic chart-reading tests on Claude Managed Agents: 59, 63 and 63 against 70, 68 and 68. The working model was Claude Opus 5.5 at `low` effort, with server-side fallback off and a safety classifier judging each tool call. The advisor was Claude Fable 5.1, which averaged 80.0 when it did the work alone at `high` under the same implementation and platform settings. These are Chartography results, from Surge AI's benchmark.